**Q: If we pin the Anthropic Terraform provider to 0.1.0, custom-tool permission policies we set outside Terraform stay untouched, since that version doesn't manage them. True?**

False, and the reset on 0.1.0 is harder to see. On version 0.1.0, updating an agent resets a custom tool's permission policy that was set outside Terraform to `always_allow`. This happens even when the update doesn't touch that tool, and the plan doesn't show it. Version 0.2.0 (2026-12-15) added `permission_policy` to custom tools. There, on `anthropic_beta_agent`, you can write the policy in the configuration or list it under `ignore_changes`, and any return to `always_allow` appears in the plan.